# Anthropic Terraform Provider for the Claude Platform: Questions and Answers

**Is there a way to set up Claude Platform stuff as code, or do I have to do it by hand?**

There is. Anthropic announced in the Claude changelog on Dec 3, 2026 that the Anthropic Terraform provider was available in beta. A Terraform provider is the component that lets Terraform work with a given service's resources, and this one lets you manage Claude Platform resources as code. The announcement describes it as a new official provider. Keep the release stage in mind when you plan around it: as of Dec 3, 2026, it was a beta.

**We already run Terraform for the rest of our infrastructure. I assume Claude Platform changes would go through our usual workflow rather than some special Anthropic process. Is that right?**

That is right. According to Anthropic's Dec 3, 2026 changelog entry, changes made with the Anthropic Terraform provider (beta) "follow the same review, plan, and apply steps as the rest of your infrastructure." A change to a Claude Platform resource is written as code, reviewed, planned and then applied, as your team's other Terraform changes are. If a colleague adds a workspace definition, for example, it can pass through the steps your team already uses.

**Which org-level things does it handle? Workspaces?**

Workspaces are among them. The Anthropic Terraform provider, released in beta on Dec 3, 2026, covers organization resources on the Claude Platform. Anthropic names these examples: workspaces, service accounts, and Workload Identity Federation issuers and rules. Both the issuers and the rules for Workload Identity Federation are covered. Anthropic introduces the list with "such as," so these items illustrate the organization resources and are not stated to be the full set.

**I'm new to all this, and a teammate told me the Terraform provider is purely for account administration, so our agents can't be defined with it. Did she get that right?**

She was mistaken. Besides organization resources, the Anthropic Terraform provider (beta) covers Claude Managed Agents resources. Anthropic's Dec 3, 2026 announcement gives four examples: agents, environments, vaults, and skills. Your agents can therefore be managed as code with the same provider that handles workspaces and service accounts. The four named types are given as examples of Managed Agents coverage, and resource types can change while the provider is in beta.

**Where do I get it, and is the schema stable enough to build on without expecting edits?**

Install the official Anthropic Terraform provider from the Terraform Registry, using this source value:

```hcl
source = "anthropics/anthropic"
```

Note the spelling: the first part is `anthropics`, with an s, and the second is `anthropic`. The provider's source code is available in a GitHub repository. On stability, Anthropic gave a warning with the Dec 3, 2026 release: resource types and arguments can change during the beta. Configuration that you write against the beta provider may need edits if a resource type or argument it uses changes.

**I'm digging through the Claude changelog for the Terraform announcement. I figure it's tagged for API accounts. Is it, and what title should I look for?**

Yes, the account type is listed as API. Look for the entry titled "Manage the Claude Platform with Terraform", dated Dec 3, 2026 and marked Beta. It announces the Anthropic Terraform provider, which manages Claude Platform resources as code. The changelog gives the entry three labels: its surface is CLI, its department is Engineering, and its account type is API. The title together with that date identifies the right entry.